A search engineer, Elena, wants Claude to query her OpenSearch domain from the team channel. The AWS sign-in succeeds, but each query ends in `injection failed`. She tried rearranging the address and found that no other form of it exists.

This is a limit of Claude Tag's federated agent access. Agent Proxy, which signs Claude's AWS requests with the connected role's credentials, reads the service and signing region from the hostname and needs the region as the last label before `amazonaws.com`, as in `service.region.amazonaws.com` (apart from certain services that it signs with no region). For many hostname failures the fix is to use the service's regional endpoint.

A host that exists only with the region before the service name, such as an OpenSearch domain endpoint, can't be reached through a federated connection. Elena's next step is to have her admin contact Anthropic with the hostname.